A market-research agent on Claude Opus 5.6 fetches reports over many tool rounds. Its developer would like to prompt it, at each round, to request unrelated items together in one response.

Per-turn reminders in a tool loop are the main use of turn-scoped system messages in the Messages API. Such a message reaches the model for one turn only. Whenever the model should see the reminder, the application appends it after the `user` message carrying the `tool_result` blocks:

```json
{
  "role": "system",
  "clear_at": "next_user_message",
  "content": "First privately list what you need next; then request every item that doesn't depend on another's result in this one response."
}
```

The next round's tool results count as a user message and clear that copy. Requests need the beta header `mid-conversation-system-clear-at-2026-08-21`, since the feature is in beta.